An engineer at a company that uses the Anthropic Terraform provider hits an API limit during apply and opens a pull request that rejects such values while planning. The reviewer asks two questions: does this fail for everybody, and where is the proof?

Both come from the provider's REVIEW.md, which allows an error to move from apply to plan only under conditions. First, the apply has to fail for everyone. A limit that differs by organization, platform or enabled feature does not qualify. Second, the pull request has to show the failure on the base, the branch that review treats as released. It can do so with the configuration and the API's error, or with a test that pins the failure.

If the engineer's limit depends on her organization, or she shows neither form of evidence, the new error is a blocking break.